# Onboarding note: reading our Python worker

Welcome to the team. Our Claude Managed Agents setup (beta, header `managed-agents-2026-04-01`) uses a `self_hosted` environment, and this is the whole worker process:

```python
import asyncio
import contextlib
import os
import signal
from anthropic import AsyncAnthropic, beta_async_tool
from anthropic.lib.environments import EnvironmentWorker
from anthropic.lib.tools.agent_toolset import beta_bash_tool


@beta_async_tool
async def get_build_state(build_id: str) -> str:
    """Return the state of a CI build by build ID."""
    return f"Build {build_id}: passed"


async def main() -> None:
    environment_key = os.environ["ANTHROPIC_ENVIRONMENT_KEY"]
    environment_id = os.environ["ANTHROPIC_ENVIRONMENT_ID"]
    async with AsyncAnthropic(auth_token=environment_key) as client:
        worker = EnvironmentWorker(
            client,
            environment_id=environment_id,
            environment_key=environment_key,
            tools=lambda env: [beta_bash_tool(env), get_build_state],
        )
        task = asyncio.create_task(worker.run())
        loop = asyncio.get_running_loop()
        for signum in (signal.SIGINT, signal.SIGTERM):
            loop.add_signal_handler(signum, task.cancel)
        with contextlib.suppress(asyncio.CancelledError):
            await task


asyncio.run(main())
```

Of the three helpers that the Python, TypeScript and Go SDKs provide, we picked `EnvironmentWorker`, the one meant for most cases. Polling, setup and tool runs are all inside it, and it manages the `AgentToolContext` and the toolset for us.

Notice that the environment key appears twice: as `auth_token` on `AsyncAnthropic`, and as `environment_key` on the worker. The decorator `@beta_async_tool` turns `get_build_state` into a custom tool.

The line you are most likely to edit is `tools`. It takes a factory: the worker passes in the session's `AgentToolContext` (our `env`) and gets the tool list back. Omitting the option gives the standard agent toolset. Once you supply a list, it has to name every tool that the agent can call, because the worker answers nothing outside it. Ours serves bash and the build lookup only.

Because `run()` continues indefinitely, we wrap it in a task, cancel the task on `SIGINT` or `SIGTERM`, and suppress the resulting `asyncio.CancelledError`.